**Q: Surely a polite "let me know if you want changes" is enough of a follow-up for the k12-lesson-plan-creation skill?**

It is not. Anthropic's skill tells Claude not to write that phrase and calls it "a non-offer." The closing message must instead offer 3–4 high-leverage, specific iteration options customized to the lesson's subject and topic. For a 3–5 ELA (English language arts) reading comprehension lesson, the skill gives this example: "Would you like to (1) add more scaffolds for English learners, (2) differentiate by proficiency level, or (3) adapt to be specific to your state standards?" These options come last in the closing message.